**Files from a GitHub repository in a Claude Desktop project**

Adding repository files to a project is available in Claude Desktop 20.12914.0 or later on third-party inference, unless the admin sets `projectCoordinatorEnabled` to `true`. Claude Desktop uses the user's sign-in to the local GitHub connector, the github-mcp-server copy built into the app, to copy the files into the project's folder on the device. When the user wants newer versions of those files, **Sync now** fetches them.